**Using Claude Code from a phone against files on your own computer**

*Q: I'm new to this. I want to steer Claude Code from my phone, but the project files are on my laptop and it talks to a dev server on my home network. Which cloud environment setting gives me that?*

What you want is Remote Control, which is a different feature from cloud environments. Remote Control connects the web and mobile interfaces to a Claude Code session running on your own machine. That session uses your laptop's files and your laptop's network, and no cloud environment is involved.

A cloud session, by contrast, runs inside a cloud environment, where you configure things such as network access and a setup script. Pick Remote Control whenever the session should work with your own machine's network and files instead.